**So once Mem is hooked up to Claude, it's read-only, right? Claude can look at my notes but not change anything?**

No, the Mem connection goes beyond reading. Mem, the AI notebook listed in the Claude Marketplace, describes five kinds of requests you can make simply by asking Claude once your knowledge base is connected. Claude can search your AI notebook for context, which is the reading side. It can also capture and recall ideas, save chats into new notes, edit and update living docs, and organize your AI workspace. Several of those involve writing to Mem: saving a conversation creates a new note, and updating a living doc changes one that already exists.